**The probe's blind spot for partial fixes**

The replay probe counts thinking blocks dropped when test conversations are resent to a Claude API model with preserved thinking, such as Claude Fable 5.2. It has a blind spot. As long as any history edit survives on the first-break pair (the requests where the conversation first broke), the drop count cannot move. A probe run after one correct fix among several needed therefore shows identical breaks. That result is no reason to revert. The pair diff from `prefix_diff.py` shows whether the targeted edit is gone.